# Troubleshooting: missing contribution data in Claude Code analytics

This entry covers the Claude Code analytics dashboard for Claude for Teams and Claude for Enterprise, where contribution metrics (public beta) show PRs and lines of code shipped with Claude Code assistance.

**The dashboard shows usage metrics and nothing about PRs.**
Check three conditions. Contribution metrics cover only repositories hosted on github.com, so repositories on GitHub Enterprise Server get usage metrics alone. The same limit applies to an organization that has Zero Data Retention enabled, and to one that uses customer-managed encryption keys. In these cases the usage-only view is the expected behavior.

**My GitHub organization is absent from the list during GitHub authentication.**
Ask an owner of that GitHub organization to link it to your Claude organization.

**I enabled the feature and no data has arrived.**
The first data usually shows up within 24 hours of enabling, and it refreshes daily after that.

**I see "Data processing in progress".**
Come back in a few days. If there is still nothing, have a GitHub admin confirm that the Claude GitHub app is installed.

**Some developers are missing from the Leaderboard chart.**
The chart displays the top 10 users only. For everyone's contribution data, click **Export all users** on the **Leaderboard** chart, which downloads a CSV file covering all users.